When a law school clinic interviews a new client about an immigration matter, the intake has seven subjects to work through: the client's status, entry, any prior applications, country conditions, family, criminal history, and the timeline. In Anthropic's Claude for Law School Clinics plugin, the `/client-intake` skill has a template file covering those subjects, and that file is named `immigration.md`.